**Q: What does the Claude Tag API actually cover, and is it generally available yet?**

It is not generally available. The Claude Tag API is in beta, and its beta header value is `experimental-claude-tag-2026-10-21`, sent in the `anthropic-beta` header. Its job is to manage Claude Tag in Slack. Access is restricted by organization type: only Claude Enterprise organizations can use it. Before you plan an integration, confirm that your company has a Claude Enterprise organization, because the API isn't offered to any other kind.

```
anthropic-beta: experimental-claude-tag-2026-10-21
```